**Q: Does every Claude Enterprise MCP tunnel behind a forward proxy need that follow-up egress policy change? Ours runs on Docker Compose, and a sister team's runs on Helm.**

A: No, the step is conditional. It applies to a running stack on which the forward proxy was added under `mcpServers` in the Helm chart's egress policy, that is, under `networkPolicy.egress.mcpServers` in `values.yaml`. Your Docker Compose install doesn't meet that condition.

The sister team needs the step if their stack was already running and they added the proxy there. In that case, once the tunnel client's `doctor` check shows that each pod uses the forward proxy, they point `networkPolicy.egress.anthropic` at the proxy's IP ranges and port, remove only the proxy from `mcpServers`, and apply the change.